Some machine-hour estimates rest on weak ground, such as an estimator's judgement, the routing of a similar part, library feeds, or a feature path run without cutting data. Such a number may be used, but it must not be shown as firmer than it is, and it must state what would strengthen it, such as a current routing or plant SFM for the material and tool. In Anthropic's Claude for Manufacturing plugin, the `quote-build` skill groups these estimates as first principles, rung 4 and last on its hours ladder.